Funding can run out, a key collaborator can leave, and a competitor can scoop the work. On the scientific side, technology may not work as advertised, biological assumptions may prove false, and results may fail to support the hypothesis. These six kinds of trouble make up the explanation of why adversity is inevitable in a research project, as set out by the Adversity Response Planning skill in Anthropic's Bio-Research plugin.